**Default system prompt in the Claude Agent SDK**

The Claude Agent SDK's default system prompt has been a minimal one since v0.1.0, in both TypeScript and Python. In v0.0.x, when the product was the Claude Code SDK, a `query` call with no system prompt option used Claude Code's system prompt. This is a breaking change: code that depended on the earlier behavior must explicitly request Claude Code's preset, named `claude_code`.

```typescript
import { query } from "@anthropic-ai/claude-agent-sdk";

// v0.0.x: Claude Code's system prompt. Since v0.1.0: minimal system prompt.
const result = query({ prompt: "Hello" });
```